A newly hired clinical instructor is launching a program for immigrants who also face trouble with landlords. Asked during setup what his students will draft most often, he wants a starting list to react to.

The `cold-start-interview` skill of the legal-clinic plugin, in Anthropic's claude-for-legal repository, includes a table of common documents by practice area. Two rows fit his clinic:

- **Immigration:** asylum application (I-589), motion to change venue, client declaration and FOIA request.
- **Housing:** eviction answer, demand letter, repair request and motion to stay.

The table sits in Part 5 of the setup interview, where Claude asks for the 3-5 documents students draft most often in each area. His answers matter because they become the template set for `/draft`, the plugin's drafting command, and a document that is not listed gets a generic first pass.